A developer who wants a fast read on an error, some hypotheses to test, or help interpreting a stack trace (the report showing where code failed) does not need to install anything, according to Anthropic's October 28, 2025 article "Fix software bugs faster with Claude." For these tasks the article recommends Claude.ai. It describes that option as a web interface that is free to use, needs no setup, and works from any browser as well as on desktop and mobile devices.